Three regional teams at a grocery delivery company each connected Claude to their own stock database, and each deployed differently. One engineer now has to refresh the signing authority for all three and hopes for a single runbook.

Claude Enterprise MCP tunnels have three procedures for replacing a certificate authority (CA), chosen by what was supplied at deployment:

| Supplied | Helm values | Docker Compose `setup` service | What gets replaced |
| --- | --- | --- | --- |
| No certificate | No `caSecret` or `serverCertSecret` | `--register-ca` | The CA that setup created |
| A CA and its key | `caSecret` | `--ca-dir` | Your own CA |
| A server certificate | `serverCertSecret` | None | The server certificate's CA |

The engineer reads each team's Helm values or Compose file and matches a row. A team whose Compose `setup` service has `--ca-dir` replaces its own CA, for example. Every `kubectl apply` or Kustomize install uses the last row, with the Helm steps.